Crop-disease questions from farmers go to Claude Fable 5.2 through an agronomy app's PHP backend. Wanting a backup model for declined questions, the developer added a `fallbacks` argument to the existing `$client->messages->create()` call and changed nothing else.

That covers one of three requirements. Server-side refusal fallback on the Claude API, where another model is named to handle a request that `claude-fable-5-2` refuses, needs all of these together:

1. The `fallbacks` parameter, naming `claude-opus-4-8` as the fallback model.
2. The beta header `server-side-fallback-2026-07-01`.
3. The beta messages call, which in the Anthropic PHP SDK is `$client->beta->messages->create()`.

The fix is to move the request to the beta call and pass the header as `betas: ['server-side-fallback-2026-07-01']` next to `fallbacks: [['model' => 'claude-opus-4-8']]`. This route applies where the provider has server-side support. With no fallback in place, a refused request just stops.